**`case "wait": pass` in a Python async tool loop**

`case "wait": pass` defers the answer to a wait call. Anthropic's example for Claude async tools goes through the calls of a Messages API response twice. The first pass starts or answers the other tools and does nothing for `wait`. A second pass, after every new call has started, adds the wait answers. By then the set of running calls is current, so the answer accounts for background work launched from that same response.

```python
case "wait":
    pass  # Answered after every new call has started
```